After many tool calls and with a large working context, messages from Claude Fable 5 can become hard to follow. Typical signs are steps strung together with arrows, more implementation depth than the reader can use, phrasing that is too technical, and mentions of thinking that was never visible to the user. Developers of agentic or long-conversation applications can reduce these symptoms by adding a communication-style addendum to the prompt.